**Parallelizing tasks across STAAD.Pro models**

Tasks can be parallelized across models when Claude's connection to STAAD.Pro reaches several running instances of the software at the same time. Bentley Systems Inc. lists this ability among the key features of its Claude marketplace plugin and calls it "Multi-instance support". The plugin that makes these simultaneous connections is the OpenSTAAD MCP Server.